Inès leads developer tooling at a company where a few teams have started using an AI coding assistant, each in its own way. Her manager wants to know whether any large organization manages such a tool across all of its engineers rather than team by team.

Doctolib is one such case. According to the description of a Code with Claude London session on building AI-native at enterprise scale, Doctolib governs Claude Code across its entire healthcare engineering organization. Its bet on Claude differed from those of the other two companies on the session, Delivery Hero and monday.com. To hear what Doctolib built, where it broke, and how it keeps up with a model that changes every few months, Inès can watch the session recording on claude.com.